# Interview question: scheduling changes in a compacting Claude agent

**Question.** An agent on the Claude API uses prompt caching and compacts its history at a token threshold. Partway through, it needs higher effort and an extra tool. When and how should it make these changes?

**Partial answer.** "Make them when compaction fires, since the cache is being rebuilt anyway."

This is one request too early. The request that triggers compaction still carries the whole conversation, so an invalidating change there writes all of it to the cache again. In Anthropic's issue-triage sessions on an earlier model, which moved from low to default effort and added one tool, that timing cost $0.92 USD per session. Changing mid-session cost $0.95 USD. Waiting for the first request after compaction brought it to $0.75 USD, and accuracy differences were within run-to-run noise.

**Better answer.** "Use the first request after compaction, but first ask whether the model runs the prefix check."

The earlier model did not. On models that do, an edit to the system prompt or `tools` can be rejected with a 400 error, natural break or not. Anthropic confirmed this on Claude Opus 5.5 and Claude Fable 5.2: requests with such edits that also sent earlier thinking blocks back got the 400 error even directly after a compaction at a token threshold.

**Full answer.** "Send the changes inside `messages`, where the model and platform support it."

- Effort: per-message effort (beta) keeps the cache, unlike a top-level `effort` change.
- Instructions: a mid-conversation system message keeps the cache, unlike a system prompt edit.
- Tools: the add, remove, or turn off tools feature (beta) adds the tool in a message.

A strong candidate adds that model support for mid-conversation system messages and per-message effort has to be checked first.